The error code `async_tools_unsupported` points to one of three causes when a Claude Managed Agents session create returns a 400. A model may not support async tools (the option that lets the agent work while tool calls run), async tools may not be offered to the caller, or they may not be offered for the session's configuration. The code appears in `error.details.error_code`. To recover, send the create request again without the `async_tools` field.